Three months to implement a minimum viable product (MVP), followed by new features every 1-2 months: that is the development timeline Anthropic's case study reports for a qualitative market research tool that uses Claude. The tool is Quillit, developed by Civicom, and the timeline appears among the results that the case study credits to Quillit's work with Claude.